**"Looks Right" and "Is Right" in Financial AI: The Rogo Case**

A recurring problem in applying AI to finance is that output can appear correct without meeting professional standards. Rogo, an AI platform built specifically for finance, has organized part of its staff around this problem. Anthropic's customer Q&A describes Rogo as a North American software startup that uses the Claude Platform.

Strib Walker, Rogo's Head of Product, said in that Q&A that finance demands very bespoke tools and that the difference between "looks right" and "is right" is enormous. Correctness, in his account, depends on context: it varies by specialty, firm, industry, team, and even individual senior preferences. He said that general models may understand standard financial line items from a 10-K filing but often miss nuances, such as which ratios matter most, which peers are appropriate, or how information should be presented. Walker added that these details can change the interpretation entirely.

To close the gap, Rogo embeds a team of former bankers, investors, and research analysts alongside its AI researchers and engineers. The two groups work together on model evaluation, prompting, artifact pipelines, and workflow design. Their task is to map how the work is actually done on the desk onto what frontier models like Claude can do.

Finance-specific judgment also appears in how Rogo defined success with Claude. Walker listed three components. The first was measurable improvement on Rogo's internal finance benchmarks. The second was production-grade quality on artifact generation (the creation of outputs such as decks), as graded by Rogo's finance evaluators. The third was a deployment that met the security, privacy, and compliance bar that customers require, at the speed they expect Rogo to move.